Holding someone else's credential is worth less when it works only from networks the attacker isn't on. An organization can get that effect for API keys by accepting covered requests from specific IP ranges only, and a Claude Enterprise organization can get it for user sign-ins through a list of its own. Possible benefits are avoided data leaks and a smaller chance of paying for abusive use. Anthropic calls this beta feature IP allowlisting.